**`status: "running"` and the summary request**

`status: "running"` is a value that a `tool_result` block can have when a Claude application uses async tools. For on-demand compaction (Messages API beta `compact-2026-09-04`, select models), such a block is a blocker: any request that sets `compaction` returns a 400 error when its `messages` contain one. The condition is the block's presence in `messages`. Completion of the tool doesn't change the outcome, so the 400 continues for as long as the block remains in the list being sent.